Claude Design, Claude Slides, Claude Docs, and Claude Data are on by default, according to Anthropic's Claude Design page. Claude Sheets, Claude Whiteboards, and Claude Motion will be on by default starting January 6, 2027, and admins can turn them on sooner or keep them off. Exceptions apply to organizations that are HIPAA-enabled, have organization-wide zero data retention (ZDR), or use customer-managed encryption keys (CMEK): nothing turns on by default there, and some types aren't available. Claude Whiteboards also isn't available to organizations with K-12 terms or a hybrid deployment.